The errors for a refused cloud session in Claude Code were improved in two October 2026 releases. Version 2.1.296 (October 9) made them say why the organization's policy couldn't be loaded and name an API key or auth token that overrides the claude.ai login. Version 2.1.299 (October 14) made the error for a rejected or expired claude.ai login tell the user to sign in again with this command:

```
claude auth login
```